An administrator at a film production company switched off a device restriction in claude.ai last week. His tagging script still gets `404` for a private project that an editor created while the restriction was active.

The setting is **Require trusted devices**, under **Remote sessions** on the Capabilities page (`https://claude.ai/admin-settings/capabilities`) in **Organization settings**. While it is on, a private project that someone creates on a trusted device can start out protected. Protection applies to projects in the new projects experience and means people can use the project only on a device that they registered as trusted.

Such a project stays protected if the organization later turns the setting off. An Admin API key isn't tied to a device, so the project tag endpoints (beta) return the same `404` for its tags as for a deleted project. Changing the setting didn't remove that cause.